The lbo-model skill, part of the model-builder plugin in Anthropic's anthropics/financial-services repository, does not fix one sign convention for LBO (Leveraged Buyout) models. A sign convention here means whether outflows are shown as negative or positive numbers, and templates differ on it. The skill tells Claude to follow whichever convention the template uses and to stay consistent with it throughout the model.